The Max plan, as Anthropic described it during the Claude 4 Invite Contest, was a paid plan that combined two AI products in one subscription: the Claude app and Claude Code. It also carried Anthropic's highest individual usage limits and priority access to the most advanced features. Four months of this plan, valued at $400, was the contest's prize.